**Why tolerated exit codes vary by shell in Claude Code skills**

Claude Code accepts exit code 1 as a normal result from certain search and comparison commands that a skill injects with `` !`<command>` ``, and the list of those commands isn't the same for every shell. One list applies under the default `bash` shell. A different one, which covers `grep` and `git diff` and leaves out `find` and `diff`, takes effect when the PowerShell tool is enabled and the skill's frontmatter sets `shell: powershell`.